# Five mistaken beliefs about customer-managed encryption keys

Customer-managed encryption keys (CMEK) let an organization protect its Claude data with a key in AWS KMS, Google Cloud KMS, or Azure Key Vault. The beliefs below send troubleshooting in the wrong direction.

**"The Console check failed, so the Admin API might pass."** It runs the same test. **Verify** in the Claude Console, **Add** on claude.ai, and the Admin API's validate call share one check. When the Claude Console shows **Connection failed**, look up the causes for the provider that holds the key.

**"An IAM grant is as good as a key policy entry."** On AWS KMS, verification fails if access comes through IAM instead of the key policy. Anthropic's role has to be given access in the key policy itself.

**"A feature broke after setup, so the key must be faulty."** The feature might be one that CMEK turns off. Claude Platform and Claude Enterprise keep separate lists of these features, so check the one that applies.

**"Every CMEK error needs a configuration change."** `cmek_key_unreachable`, a 503, means Anthropic couldn't reach the workspace's key, and the first response is to retry the request. If it continues, check that the key is available in the key management service, or contact Anthropic support.

**"A key can always be chosen while creating the workspace."** On Claude Platform on AWS, this fails when the key policy lists workspaces, since a workspace that doesn't exist yet can't be on the list. Create it without the key, and add it to the key policy afterward.